An on-call engineer sees an unfamiliar line in the logs of her team's relay server each morning as developers start Claude Code: `HEAD /api/hello`, refused because no such route exists. Some developers' machines never send it. She wonders whether she has to build the route.

She doesn't. An LLM gateway that uses the Anthropic Messages format, the one selected by `ANTHROPIC_BASE_URL`, receives `HEAD /api/hello` from Claude Code at startup as a connection-warming probe, and the gateway can reject it. She can leave the refusal in place and stop treating the line as an incident.

The gaps have an explanation as well. Claude Code skips the probe when an HTTP proxy or a client certificate is configured, so machines set up with either one don't send the request.